**Grant admin consent for {your tenant name}**, under **API permissions** in Microsoft Entra, approves the permissions of the Claude for Government Microsoft 365 connector app a single time for all members of the Microsoft tenant. Members then sign in from Claude Desktop without being asked to approve anything themselves. Before consent is granted, sign-in shows Entra error `AADSTS65001`, or, where the tenant allows members to approve permissions on their own, a consent prompt for each member.